**`@file` and `@directory/` references in Claude Code**

An @-reference in Claude Code points Claude at the code that matters for a request. Use `@file` to refer to a single file and `@directory/` to refer to a directory. When the problem shows up as an error message or a log, that output can be pasted directly into the prompt instead. Supplying relevant context this way is more effective than elaborate prompting. A short request with a reference attached looks like this, with `@file` replaced by the real file:

```
Explain @file and where it is called from
```